The iubenda plugin for Claude works with every iubenda plan, including the free one, according to its listing in the Claude marketplace. Titled "iubenda: Privacy policy & cookie banner", the plugin lets users ask Claude to generate a privacy policy, a cookie policy, and terms and conditions for a website or app, and to set up a cookie banner.